A poller that reads the Claude Platform Compliance API Activity Feed in back-to-back `created_at` windows can miss events that are indexed late. The feed normally lags by 1 minute, but two activity types may surface as much as 2 business days after the `created_at` time they carry. Extending each window back over the previous one by 2 business days or more catches them. The types needing this overlap are Access Transparency's `anthropic_access` (human views) and `cmek_preserve` (preservations).